`networking` and `injection_location` sit side by side on an `environment_variable` vault credential in Claude Managed Agents (beta), and each scopes the secret along its own axis. Inside `networking`, `allowed_hosts` names the hosts for which the secret is substituted. The optional `injection_location` object holds two booleans, `header` and `body`, that select the parts of the request. Neither setting depends on the other. Java and PHP SDK users write `injectionLocation`, and C# and Go users write `InjectionLocation`.

```json
{
  "networking": {"type": "limited", "allowed_hosts": ["api.notion.com"]},
  "injection_location": {"header": true}
}
```